**Q: Checking my understanding of the Anthropic Terraform provider: in `anthropic_beta_agents`, does the permission policy look the same for custom tools, MCP tools and the agent toolset?**

It does. In the `anthropic_beta_agents` data source, a tool's `permission_policy` has three read-only nested attributes: `always_allow`, `always_ask` and `auto`. It is an object holding those three attributes, not a string. The same shape appears at each of these paths:

- `items.tools.agent_toolset_20260401.configs.write.permission_policy`, for the `write` tool
- `items.tools.agent_toolset_20260401.default_config.permission_policy`, for the agent toolset's default configuration
- `items.tools.custom.permission_policy`, for custom tools
- `items.tools.mcp_toolset.configs.permission_policy`, for MCP toolset configs

Custom tools carry one extra condition. Their `permission_policy` can be absent when none was set, and an absent policy means `always_allow`.